**`fileCheckpointingEnabled`**

`fileCheckpointingEnabled` is a Claude Code setting that turns off or on the file snapshots that the `/rewind` command restores. It is grouped with the memory and context settings. Because its scope is `Any file`, it may appear in `~/.claude/settings.json`, `.claude/settings.json`, `.claude/settings.local.json`, or the managed settings an organization deploys.